**I route downloads by ID prefix. A `claude_file_` ID showed up in `generated_files`, so which endpoint gets it?**

Send it to the generated-file endpoints, and stop routing by prefix. For downloads and metadata in the Claude Enterprise Compliance API, IDs are opaque strings, and the endpoint depends on where you found the ID:

| ID came from | Content | Metadata only |
| --- | --- | --- |
| A message's `files` array, or a `project_file` attachment | Download file content | Get file metadata |
| A message's `generated_files` array | Download a Claude-generated file | Get generated-file metadata |

Both generated-file endpoints accept every ID in `generated_files`, the array of files the assistant created through tool use, whether the ID begins with `claude_gen_file_` or `claude_file_`.